**When an alias like `checkup` changes a bundled Claude Code skill**

A bundled skill in Claude Code can have an alias, and `/doctor` has `checkup`. A visibility value written under the alias reaches the skill itself in two places: managed settings, which an organization deploys, and settings files supplied with `--settings`. So an entry named `checkup` in those files applies to `/doctor`. The setting that holds such entries is `skillOverrides`.

```json
{
  "skillOverrides": {
    "checkup": "user-invocable-only"
  }
}
```